# Deception and flooding: two attacks on MCP event webhooks

SEP-3415, the Events Extension proposal for the Model Context Protocol (created 2026-10-05, status Final), lets a client register a callback URL with `events/subscribe`, after which the server POSTs signed events to it. As a Final SEP it records the design as accepted; the current MCP specification is authoritative for later changes.

**Signatures.** The proposal does not define a new signing scheme. It profiles Standard Webhooks: the headers `webhook-id`, `webhook-timestamp` and `webhook-signature`, HMAC signatures marked `v1,`, secrets marked `whsec_`, and rotation through multiple signatures. Verifier libraries already exist in most languages, and an asymmetric variant (`v1a,`) is already defined. The price is reliance on an external community specification, which is small, stable and pinnable.

**The secret.** `delivery.secret` is REQUIRED, comes from the client, and is specific to one subscription. Server-generated per-subscription secrets would create a write-back race after subscribe, and per-endpoint secrets would need an out-of-band registration step.

**Deception.** A valid HMAC tells the endpoint that the delivery belongs to a subscription this endpoint originated, which is a stronger statement than "the server sent it". A third party therefore cannot deceive the endpoint.

**Flooding.** Signatures do nothing about volume. An attacker may name a victim's URL in a subscription, and every POST still lands on the victim. For this reason the endpoint has to be verified before delivery is activated. A consent handshake, the pattern used by WebSub, SNS and Event Grid, limits attacker-induced traffic to a single POST per `(principal, victim-url)`, where the principal is the authenticated MCP identity behind the subscription. Verification results are cached per `(principal, url)`, so a check passed by one principal never excuses another from the challenge.